**A pairing session before creating the workspace**

Priya and Tomás were preparing Enterprise Frontier Safeguards (EFS, in beta) on Claude Platform on AWS. Their organization had no Legacy Zero Data Retention (ZDR) arrangement.

Tomás suggested saving time with the Default Workspace. Priya pointed out that it can't use EFS, and that EFS calls for a new workspace even when others already exist. "Only our internal tooling traffic is supposed to be on EFS," she added. "EFS covers every request to every model in a workspace where it's on, so the rest stays in separate workspaces."

On the Workspaces page, Tomás reached for the **Enterprise Frontier Safeguards** card. "Not yet," Priya said. "That card needs our bucket, and without Legacy ZDR we add the bucket after the workspace is created. Leave it unselected, and tell the team not to send requests here until EFS is turned on."

The **AWS region** field came next. Tomás remembered `us-east-1` and Priya remembered `us-east-2`, and both were right about different resources:

| Resource | Region Anthropic recommends |
| --- | --- |
| Workspace | `us-east-2` |
| Amazon S3 bucket | `us-east-1` |

The workspace recommendation exists to avoid network transfer costs. It isn't required, but the workspace region can't be changed later, so they confirmed it before continuing. The bucket's cloud account and region are meant to be chosen before setup starts, and they had settled both.

Tomás raised one last item: their AWS organization blocks outside accounts with resource control policies (RCPs). Priya had already asked for an exception for Anthropic's AWS account, a request that should go out early.